Claude has been reading the firmware code at a company that makes soil-moisture sensors, and the lead engineer now wants it to push fixes too. She adds the firmware repository to the write list, sends that list alone, and gets a `400`.

Her tool calls the Claude Tag API, a beta for Claude Enterprise organizations, where a Bundle holds repository access in two lists: `repositories` for write access and `read_only_repositories`. The code `repository_read_only` appears when an update carries only `repositories` and a newly added entry covers a repository that the Bundle has as read-only.

To grant write access, she sends both lists in the update. If the upgrade was accidental, she removes the entries named in `error.details.repositories`, and the access stays read-only.

```text
repositories: an entry would raise read-only access that the bundle grants; send `read_only_repositories` too; `details.repositories` lists each one
```